`write` and `bash` are the tools that a `claude-opus-5-6` coding agent on Claude Managed Agents (beta) uses in a sample run started by one user message. The message asks for a Python script that generates the first 20 Fibonacci numbers and saves them to `fibonacci.txt`. The agent creates the script with `write`, runs it in the sandbox with `bash`, and calls `bash` again to verify the file. Printed output looks similar to this:

```text
I'll create a Python script that generates the first 20 Fibonacci numbers and saves them to a file.
[Using tool: write]
[Using tool: bash]
The script ran successfully. Let me verify the output file.
[Using tool: bash]
fibonacci.txt contains the first 20 Fibonacci numbers (0 through 4181).

Agent finished.
```